Students using a chemistry homework helper can tap a button to show or hide Claude's reasoning. The developer delays releasing it, worried that each tap will throw away the cached conversation and its long curriculum prompt.

The button is safe. Thinking settings are part of the prompt on the Claude API, but several changes between requests leave the prompt cache intact for tools, system prompt and messages:

- changing the thinking `display` setting, which is what the button does
- setting a value to its default
- appending per-message effort
- adding guidance to the latest user message

The helper can therefore also nudge Claude on a hard problem through the last two options. The risky changes are to `thinking.type`, `budget_tokens` or top-level effort, which should be treated as invalidating the whole cache.